An IT lead at a logistics company, Hana, keeps getting tickets about failures in Claude Code, and she needs to know whether to look at her own setup or somewhere upstream.

Most server errors in Claude Code come from the inference provider, meaning the service that produces the model's responses. On the Anthropic API, that is Anthropic's service. On Amazon Bedrock, Google Cloud's Agent Platform, Microsoft Foundry, or a custom gateway, it is the service behind that provider's endpoint.

Two errors also cover causes on Hana's side. "Auto mode cannot determine the safety of an action" and "Agent terminated early due to an API error" can stem from situations such as an Amazon Bedrock account that can't invoke the classifier model, or a subagent that hit a usage limit. For tickets naming either error, she should check those local causes as well as the provider.